The workspace container in Claude Managed Agents (beta) is provisioned per session, where a session is one run of a saved agent configuration. Its job is tool execution: bash commands, file operations and code issued by the agent all run inside it. The container does not host the agent loop. That loop runs on Anthropic's orchestration layer, so a session involves two locations, one for the loop and one for the tools.